# Troubleshooting: chats, tasks, and Code sessions won't start in Claude Desktop on 3P

**Symptom.** On a device that runs Claude Desktop on third-party (3P) from the standard installer, chats, tasks, and Code sessions can't start. It may be a new device or one that worked until a recent app update.

**What to check.** See whether the perimeter firewall blocks `downloads.claude.ai`. That host delivers the VM workspace bundle and the Claude CLI binary, which the app fetches in the background or at session start. A device that hasn't downloaded them yet can't start sessions while the host is blocked. A device that once had them can hit the same problem later, because app updates often change one or both components and the new versions come from the same host.

**Fix.** Allow `downloads.claude.ai` for every standard-installer device, no matter how the app is configured. A rule by hostname (SNI) for HTTPS on port 443 is enough, and you don't need to match URL paths. Port 443 is the default for hosts that Anthropic names explicitly, unless an entry states an exception, such as plugin updates over SSH.

**Who isn't affected.** The offline installer variant ships both components inside the installer package, so devices installed with it don't have this failure.

**Repeated requests to the same host.** The app also polls `downloads.claude.ai` every 5–15 minutes for the Claude Code model catalog, which is signed picker metadata. Offline-installer devices make this request too. The app doesn't need the catalog to run.